# Review: local setup notes for a service that uses the Anthropic Rust SDK

A pull request adds these setup steps for developers:

```sh
unset ANTHROPIC_API_KEY ANTHROPIC_AUTH_TOKEN
ant auth login
```

Its description says: "The service picks up this login. The builder also sets `x-api-key` through `default_header` for convenience."

**Comment 1: the login step is sound.** `ant` is Anthropic's command-line tool, and `ant auth login` stores the login for the active profile by default. The Rust SDK's `build` method can use that profile.

**Comment 2: the login is not guaranteed to be chosen.** The active profile (`credentials::profiles::ConfigDir::active_profile`) is the third and final step of the credential search. A developer whose shell sets `ANTHROPIC_PROFILE`, or has a full set of workload identity variables, gets that credential instead. Please mention this in the notes.

**Comment 3 (must fix): the header defeats the login.** Setting `x-api-key` with `default_header` makes the SDK skip the search entirely. The same is true of `authorization` and `api-key`, and of any of the three placed in the `ANTHROPIC_CUSTOM_HEADERS` environment variable. In that case the base URL of a profile is not used either. Drop the header if the service is meant to rely on the saved login.

**Comment 4: placement of `build`.** After the header is removed, `build` will read profiles, and it does so with blocking I/O. Check that it is called somewhere a blocking read is acceptable, such as service startup.